`GET /v1/sessions/{session_id}/threads/{thread_id}/stream` reads one thread of a Claude Managed Agents (beta) session, and it is the endpoint that carries previews for the subagent that owns the thread. Previews are the incremental text of event deltas, sent while the model is still generating. The endpoint accepts `event_deltas[]` just as the session-level stream does:

```text
GET /v1/sessions/{session_id}/threads/{thread_id}/stream?event_deltas%5B%5D=agent.message
```

Here `%5B%5D` is the percent-encoded `[]`.